**Q: I'm new to this and a bit confused. My scanning sandbox needs the internet to install packages, but I keep hearing it should be offline. How can it be both?**

The two happen at different times. In "Using LLMs to secure source code" (May 27, 2026), Anthropic recommends giving the sandbox network access only while you set it up. During that phase you pull dependencies, build, install tools, deploy the target, and run the existing tests to confirm everything works. Then you snapshot the environment and remove its network access. While scans run, the only traffic allowed goes to the model API, routed through a local proxy. Each run starts by loading the snapshot, so every scan begins from the same clean slate.